A developer building a desktop app for online music lessons wants the teacher to see her own camera picture in a corner of the window, so she can tell whether her hands are in frame.

The `video-sdk/windows` skill in the partner-built Zoom plugin (anthropics/knowledge-work-plugins) offers the Canvas API as one option for self video in the Zoom Video SDK for Windows. With it, the SDK renders directly into a window handle, and no YUV conversion is needed. The code gets the session, then the local user, then that user's canvas, and finally subscribes:

```cpp
IZoomVideoSDKSession* session = sdk->getSessionInfo();
IZoomVideoSDKUser* myself = session->getMyself();
IZoomVideoSDKCanvas* canvas = myself->GetVideoCanvas();
canvas->subscribeWithView(selfVideoHwnd, aspect, resolution);
```

Here `selfVideoHwnd` is the corner window, while `aspect` and `resolution` take values such as `ZoomVideoSDKVideoAspect_PanAndScan` and `ZoomVideoSDKResolution_Auto`. The skill places the self-video subscription in the `onSessionJoin` callback.